**Postmortem: a Claude API savings sprint that had to be rolled back**

*What happened.* A team running a document-extraction agent on the Claude API was asked to cut its bill. In a single release it moved to a cheaper Claude model, lowered effort and tightened budgets. The project's eval was run only after the release, and it showed a drop in quality that nobody could trace to any one of the three changes.

*First cause: the levers were pulled in the wrong order.* Model choice, effort, budgets and multi-model architectures are tradeoffs, meaning that they give up intelligence to save money. Each one alters what the model is able to do, and going too far loses quality. The team had not yet touched the free wins: prompt caching, input-token hygiene, loop hygiene, output-token hygiene and batch processing. Those levers reduce spend while output quality stays where it was, and they come first.

*Second cause: failures were left out of the arithmetic.* The forecast counted the lower token price only. Each failed extraction still billed its tokens, then billed a retry, then caused rework for the people who consume the output. Cost and quality have to be judged as a pair.

*Third cause: changes were bundled.* A project with an eval can treat cost levers as a hillclimb, in which a single change is run against the eval and is then kept or reverted before the next begins. That loop is also what shows whether a published savings estimate holds for this particular project.

*Actions.* The release was reverted. The free wins will be applied individually against the eval, and tradeoffs will be considered only once that list is exhausted.